**Where do I look first when a request with `fallbacks` ends in a refusal anyway?**

*Building a triage runbook for our on-call engineers. Claude API.*

Put two response fields at the top of the runbook: `stop_details` and `usage.iterations`. Together they explain why server-side fallback (beta header `server-side-fallback-2026-07-01`), which retries a refused request on another model, didn't produce an answer. `usage.iterations` lists every model that ran, in order.

Check first for a `fallback_message` entry, since it points to the most likely cause. If one is there on a refused response, the fallback did happen: a second model received the request and also declined it. The remedy in that case is to rephrase the request. When no such entry exists, move on to the other causes, such as an excluded refusal category.